**Claude coupons and promotions: general eligibility**

Coupons and promotions for Claude are generally available only to users who are trying out a paid plan for the first time. The qualifying condition is being new to paid Claude plans, so active paid subscribers and former paid subscribers normally fall outside it. A separate restriction applies to billing through a mobile store: people who subscribe to Claude through an App Store, on iOS or Android, cannot take advantage of promotions at this time.